Spotting the potential impact of a code change before it turns into a problem involves understanding how that change spreads through a system. Advanced agentic coding tools can do this and can follow execution paths across several files and frameworks, according to Anthropic's Code Modernization Playbook. The example that the playbook names for this ability is Claude Code.